A freelance grant writer is halfway through a long funding analysis and has heard that Claude's layout is changing. She starts copying her work into a notes file in case it disappears.

She doesn't need the copy for that reason. When an account moves to the new Claude experience, where Claude Cowork and chat are merged, its chats, Cowork tasks, projects, settings, connectors, skills, artifacts, and files carry over. Her funding analysis will appear in Recents, a single list holding both chats and Cowork tasks, and it opens as it did before so she can continue it. The model picker and the "Code" tab stay where they were.

One exception applies to Enterprise plans: tasks that ran on the user's computer need Cowork on for both the role and the organization, and they open read-only if an admin turns it off for either.